**Avoiding per-user prompts when deploying Claude for Outlook**

To keep each user from being prompted separately, an organization arranges access to mail and calendar data before it rolls out Claude for Outlook. That data comes through Microsoft Graph, whose token remains inside the user's Outlook client; neither Anthropic nor the organization's LLM gateway ever receives it. Access is approved once for the whole tenant, by someone holding the Global Administrator or Cloud Application Administrator role, and it is needed no matter which platform serves the model. This step is the Microsoft Graph admin consent.